An agent built on the Claude Agent SDK can start out already holding standing instructions and remembered context. Claude Code picks this material up on its own at initialization, provided it sits in a particular file in the project directory; the Python example in the Claude Cookbook's chief of staff tutorial (September 12, 2025) also sets `cwd` to that directory and `setting_sources=["project"]`. The file that works as this persistent memory is named CLAUDE.md.